To stop customers applying a coupon twice, a pizza-ordering assistant on Claude Fable 5.1 deletes its discount tool from the tool list once it has been used. After that turn, findings with the pattern `tool_set_changed` show up and the earlier reasoning about the order is invalid.

The Claude API's preserved-thinking prefix check verifies that nothing before a replayed `thinking` block has changed, and the tool list is part of what it compares. Removing a plain tool mid-conversation, or adding one, invalidates every thinking block produced before the change, and the break is reported as `tool_set_changed`. A plain tool here is one that isn't held outside the comparison by `defer_loading: true`.

The assistant should stop editing the list and withdraw the discount tool by reference, leaving the tool definitions frozen for the whole conversation.